Moving a Computer Use integration on Claude Platform to the toolset form, with its member tools and batch actions, is a documented procedure and does not have to be worked out from scratch. The migration steps run in one direction: they end at `computer_toolset_20260801`, and their starting point is an integration that uses the `computer_20251124` tool.